**Tab, arrow keys, Return and Escape for reading Claude Docs comments**

Escape leaves the text of a doc in Claude Docs, and Tab then moves toward the comments. Two layouts are possible:

- **Margin icons:** each Tab goes to the next icon, and Return opens it. Icons appear in a narrow panel, when page width is set to Wide, or when the list of doc tabs (the doc's sections) leaves no room.
- **Beside the text:** Tab lands on the comments once, the Down or Up arrow moves between them, and Return or Space opens one.

Inside an open comment, Return enters the reply field and Escape closes the comment.